**Choosing a fallback mechanism for Claude Fable 5 classifier blocks**

Safety classifiers on Claude Fable 5 sometimes block a request, and API customers should have it retried on Claude Opus 4.8. Either the server or the client can do the retry.

**Which platform carries your traffic?** Server-side fallback, a beta enabled with `server-side-fallback-2026-06-01` and a `fallbacks` list on the request, works on the native Claude API and on Claude Platform on AWS. It is not currently offered on Amazon Bedrock, Vertex AI, Microsoft Foundry or the Message Batches API. There, use the refusal-fallback middleware that ships in the Anthropic SDKs for Python, TypeScript, Go, Java and C#. The middleware is also the option for anyone who simply wants the logic in the client.

**How do you get the cheaper input price?** Moving a conversation to a different model normally triggers a cache write, at 1.25× the base input cost for the 5-minute TTL or 2× for the 60-minute TTL. On a Fable 5 to Opus 4.8 fallback, those Opus 4.8 input tokens are charged as a cache read, at 10% of their base input price.

| Mechanism | What you do for cache-read billing |
|---|---|
| Server-side `fallbacks` | Nothing; it is applied automatically |
| SDK middleware | Nothing; it sends the `fallback-credit-2026-06-01` beta header on every request and you manage no tokens |
| Your own retry code | Redeem the fallback credit token yourself |

**Can you combine them?** Not on one client. The middleware and the `fallbacks` parameter are mutually exclusive. An app that has installed the middleware and still needs to send a server-side `fallbacks` request has to create a separate client instance, without the middleware, for that call.